**Production tracing and our test mocks both went blind after the `anthropic` Python SDK 1.x upgrade. One fix or two? And should I look for `httpx2` editions of the tracing packages?**

The same call fixes both, placed in two spots. These tools patch `httpx`, while SDK 1.x uses the `httpx2` fork. `httpx2.alias_httpx()` makes `import httpx` resolve to `httpx2`, provided it runs before `httpx` or the tools are imported.

For instrumentation, put it at the top of the application entry point. For tests, load it as an early pytest plugin, so it runs before `respx`, `pytest-httpx` and the test modules load.

Swapping in a `*-httpx2` instrumentation package is not the fix. If you ever consider a package with such a name, verify that it is a real, populated release before depending on it.